The agents in a resumed Claude Security scan could end up running plain git against the wrong folder when Claude's working directory is not the scan's `scanRoot`. To prevent that, for a scan whose `mode` is anything other than `scan`, Claude compares the output of `pwd` with `scanRoot` and, if they differ, passes `gitFromCwd: false` when it repeats the `Workflow` call. The Claude Security plugin for Claude Code specifies this in its `continue-scan.md` recipe.